**Measuring traffic before setting a prompt cache TTL on the Claude API**

Prompt caching stores the beginning of a request, the prefix up to a `cache_control` marker, so that later requests can read it cheaply. The TTL (time to live) sets how long that entry survives: 5 minutes by default, or 1 hour. Request logs can settle which one to use.

**Step 1. Log start times.** An entry's lifetime runs from the start of the request that writes or reads it. Record when each request begins and group the requests by shared prefix.

**Step 2. Subtract start from start.** The resulting gap includes generation time, which an idle-time metric misses. After a 4-minute generation, the next request has roughly 1 minute to begin before a 5-minute entry is gone.

**Step 3. If gaps stay under 5 minutes, keep the default.** This covers continuous traffic and agent loops whose turns generate in well under 5 minutes. Every request refreshes the entry, so the 1-hour setting would add only the doubled write price.

```json
"cache_control": {"type": "ephemeral"}
```

**Step 4. If gaps run 5 to 60 minutes, use the longer TTL.** A user who answers after 20 minutes, an agentic side-task between reads, and a generation that passes 5 minutes all land here. No other range repays the 2× write.

```json
"cache_control": {"type": "ephemeral", "ttl": "1h"}
```

**Step 5. Check the model.** Claude Fable 5.2, Claude Fable 5.1, Claude Mythos 5.2 and Claude Mythos 5.1 are exceptions to step 4. On them it usually costs less to stay on the 5-minute TTL and send a keep-alive, which is the previous request repeated with `max_tokens: 0` shortly before expiry.